**Moving from graded tasks to plain messages**

A recipe-testing app gives its agent a goal, such as adapting a dish for a smaller oven, and waits for a verdict on the finished work. It does this by sending a `user.define_outcome` event. The app runs on self-hosted Claude Managed Agents 0.16.0, and the team is scheduling an upgrade to 0.20.0.

Releases after 0.16.0 removed outcomes. A `user.define_outcome` event returns a `400` error on those releases, so the client has to send the task in a `user.message` event instead.

Timing matters as well. Outcomes that are still open at upgrade time get no verdict, so let them finish first. The app's developers should allow for that wait when they plan the maintenance window. This applies to upgrades from 0.16.0 and from every earlier release.